One platform does not use the memory-specific beta header for Claude Managed Agents memory stores, the beta feature that lets agents retain information between sessions. On that platform, developers leave `agent-memory-2026-07-22` off their memory store requests and send `managed-agents-2026-04-01` instead. The advice that applies on the Claude API, to replace the Managed Agents header with the memory header on memory store calls, therefore does not carry over. The platform in question is Amazon Bedrock.